Inference hooks place a live checkpoint in front of the model for Claude Enterprise organizations. Anthropic calls the organization's AI security server, an HTTPS service run by the organization or its security vendor, before inference runs. The server answers in real time with one of two verdicts, allow or deny. It does this for each governed request (an inference request behind a user's conversation or session) and for each uploaded file covered by file checks, which are in beta. A verdict can't rewrite or redact a prompt.